**How do I catch misspelled tool names in an MCP tool policy?**

I'm new to administering Claude Desktop on 3P and typed about thirty tool names by hand. Is there a way to verify them?

**Answer:** Use the diagnostic report. In Claude Desktop 18.19841.0 or later, it lists each name in a managed MCP server's `toolPolicy` (the per-tool `"allow"`, `"ask"`, or `"blocked"` settings) that matches none of the tools that the server offers. Any name on that list is worth comparing with the server's real tool names.

There are two limits. The report lists these names while the server is connected, so connect it before you look. It also doesn't check an entry whose `transport` is `policy-only`, so a clean report says nothing about the tool names in such an entry.